**Q: My company has us log in to AWS through IAM Identity Center, so I don't have an access key at all. Am I locked out of using Claude Code with Bedrock?**

You're not. Use an SSO profile, which is the method for anyone who accesses their AWS account through IAM Identity Center. You sign in through your browser and receive temporary credentials that Claude Code can use for Amazon Bedrock.

If you have no profile yet, create one with `aws configure sso`. Then sign in and set `AWS_PROFILE`, replacing `your-profile-name` with your own. In Bash or Zsh:

```bash
aws sso login --profile=your-profile-name

export AWS_PROFILE=your-profile-name
```